A warehouse operations lead hears the same complaint from several shift supervisors: in their Slack channel, Claude keeps showing each of them cards that offer help, with **Yes, do it** and **No thanks** buttons. Having every supervisor pause the cards week after week seems tedious.

The cards are Claude Tag's private suggestions, which Claude posts in a thread for only one person to see. The **Mute for a week** option stops them for one person for 7 days. To stop them for everyone in a channel, the lead selects **Only when @-mentioned** under the channel's **How Claude participates** setting. Claude then sends no suggestions in that channel.

The same option changes ordinary replies too: Claude waits for a person to @-mention it, though it can still reply without a mention in threads it's already part of. Each channel has its own copy of the setting.